**We're scripting our Claude Tag setup in Python and need to add a credential to an existing bundle. Is that possible, and what else can I do with credentials afterwards?**

Yes. The Anthropic Python SDK has a beta resource for this, `client.beta.organization.claude_tag.bundles.credentials`. Adding one is a call to `create`, with the bundle's ID first and the request parameters after it:

```python
credential = client.beta.organization.claude_tag.bundles.credentials.create(bundle_id, **params)
```

That line sends POST /v1/organizations/claude_tag/bundles/{bundle_id}/credentials, and what comes back is a `BetaClaudeTagBundleCredential`. The resource has five methods in total, so besides `create` your script can use `retrieve`, `update`, `list` and `delete` on a bundle's credentials.